**Choosing an input method by data shape in `ant`**

Before sending a Claude API request from the `ant` command line, look at what the data is like. If it is a single value or a brief structure, it belongs in a flag. When the body nests deeply or spans multiple lines, write it as a document and deliver it through stdin. For text or binary content that already sits in a file and has to fill a field, point to it with an `@file` reference. These three routes are the CLI's ways of supplying request bodies.